# Recipe: trying a skill that exists only on a feature branch

Mounting a GitHub repository in a Claude Managed Agents session also loads the skills kept in that repository's root `.claude/skills` directory. This holds for cloud sandboxes only. Suppose a new skill sits on a branch called `skill-draft` and has not been merged.

**Start from the ordinary mount.** This TypeScript `resources` entry checks out `main`, which lacks the draft:

```ts
{
  type: 'github_repository',
  url: 'https://github.com/owner/repo',
  authorization_token: process.env.GITHUB_TOKEN,
  checkout: { type: 'branch', name: 'main' },
}
```

The token here is the repository clone token, separate from any GitHub MCP credential.

**Point `checkout` at the draft.** Replace that line with:

```ts
checkout: { type: 'branch', name: 'skill-draft' },
```

The choice has to be made at creation. Skill discovery happens once per session and looks at the repository state checked out at session start. Dropping `checkout` altogether would select the default branch. To test one exact revision of the skill, use the commit form, `{ type: 'commit', sha: '...' }`.

**Run the session.** The clone is made during initialization, ahead of the agent's execution, and the agent can then read, edit, commit and push with `git` through `bash`.

**Iterate with new sessions.** Since discovery does not run a second time, a skill added by a later `git pull` or by switching branches mid-session is not discovered in that session. Push the revision and create another session on the branch. Repository caching helps here, because sessions that reuse a repository start faster.